**Lettered rule ids for the alcohol clause**

The ids `1.1a_alcohol_targeting_21`, `1.1b_alcohol_responsible_message` and `1.1c_alcohol_no_under_25` appeared in the sample compile of the Claude Cookbook guide "Content policy enforcement with Claude". All three came from clause 1.1 of the synthetic ad policy, which is not compliance guidance. That clause requires 21+ targeting, requires a responsible-drinking message, and bans depicting anyone who appears under 25. Each requirement became its own rule, with a letter after the clause number.